Lowering effort, the Claude Platform setting that trades cost for intelligence, has a measured price on Claude Opus 5.5. Anthropic ran the model on its SWE-bench Pro subset of coding problems and took `high` as the baseline. At `medium`, which is the model's default, Claude Opus 5.5 scored about 2.5 points lower for about 70% of the cost per task. At `low`, it scored about 8 points lower for about a third of the cost.